**`MAXIMUM_CONCURRENT_REQUESTS`**

`MAXIMUM_CONCURRENT_REQUESTS` is a Python constant in the Claude Cookbook guide "Classification with Claude" (May 19, 2024). It caps how many API requests run concurrently while a classifier is being evaluated, and it exists because of rate limits. The guide is inconsistent about the starting value: its text says the constant is set to 1 by default, while its code assigns 5. Users with a higher usage tier can increase the value to speed up evaluation. The limits for each usage tier are given in the rate limits documentation.

```python
MAXIMUM_CONCURRENT_REQUESTS = 5
```